**Checking an MCP server from CI, a shell pipeline or a coding agent**

A CI job, a shell pipeline or a coding agent needs a Model Context Protocol (MCP) client that can be scripted and whose output a machine can read. To find out which tools a local server offers and then exit, such a job can run:

```bash
npx @modelcontextprotocol/inspector --cli node path/to/server/index.js --method tools/list
```

Here `--method tools/list` names the request and `node path/to/server/index.js` is the server's launch command. The `--cli` flag selects the MCP Inspector's CLI client, the mode built for this kind of use.